**Which claude.ai user counts are estimates over a date range**

A typical error under 2% applies to six claude.ai metrics whenever a Claude Enterprise organization queries `GET /v1/organizations/analytics/users` over a date range (by sending `starting_date`) instead of a single day. The same six come back null on an aggregated row if the distinct count cannot be computed, so reporting code has to handle null. They measure distinct conversations, projects used, shared artifacts viewed, skills used, connectors used and files. Inside `chat_metrics` their names are `distinct_conversation_count`, `distinct_projects_used_count`, `distinct_shared_artifacts_viewed_count`, `distinct_skills_used_count`, `distinct_connectors_used_count` and `distinct_files_uploaded_count`. The call needs the `read:analytics` scope.